**Q: What can I actually do with the organization webhooks part of the Claude API?**

The Claude API's beta organization Webhooks API manages your organization's webhook endpoints, and every route lives under `/v1/organizations/webhooks`. It offers six operations: create an endpoint, list endpoints, get one endpoint by ID, update an endpoint, delete an endpoint, and regenerate an endpoint's signing secret. Create and list use the base path, while the other four address a specific endpoint through `{webhook_endpoint_id}`.

```
POST   /v1/organizations/webhooks
GET    /v1/organizations/webhooks
GET    /v1/organizations/webhooks/{webhook_endpoint_id}
POST   /v1/organizations/webhooks/{webhook_endpoint_id}
DELETE /v1/organizations/webhooks/{webhook_endpoint_id}
POST   /v1/organizations/webhooks/{webhook_endpoint_id}/regenerate_signing_secret
```

In order, those routes create, list, get, update, delete and regenerate the signing secret.